**Q: Anthropic Python SDK: how do I read the HTTP response headers of a Messages call?**

Put `.with_raw_response` between `messages` and `create`. The call then returns a raw response object that exposes the headers and other response metadata, in place of the usual message.

```python
import anthropic

client = anthropic.Anthropic()
raw = client.messages.with_raw_response.create(
    model="claude-opus-5-6",
    max_tokens=1024,
    messages=[{"role": "user", "content": "Hello"}],
)
print(raw.headers.get("request-id"))
```

Headers are read by name through `raw.headers.get(...)`, as with `request-id` above. To get Claude's reply as well, call `raw.parse()`, which returns the `Message`. If the request ID is the only thing you need, a normal response already exposes it as `message._request_id`.